`/discord:access group add` enables one guild (server) channel for the Claude Code Discord plugin, and `/discord:access group rm` disables it again:

```
/discord:access group add 846209781206941736
/discord:access group rm 846209781206941736
```

Guild channels start out off, so each one must be opted in individually. The argument is the channel's snowflake, its numeric Discord ID, and not the guild ID. A thread takes on the opt-in of its parent channel and needs no entry of its own.